An app for heating technicians has Claude turn equipment manuals into a retrieval index, and its eval scores answers looked up from that index. The developer tunes the indexing prompt, builds one index per prompt version, and doubles the test repetitions whenever he doubts a result.

Those extra repetitions, called reps, can't reveal his largest risk. When the prompt tuned in an eval hill-climb stochastically generates the scored artifact, such as a memory store, retrieval index or synthesized corpus, and every rep reads one build, the confidence intervals measure only the noise of scoring that fixed build. How much the build itself changes from run to run is sampled once per variant. No gate sees that variance, and it can be the larger term.

The `/claude-api hillclimb` workflow measures it directly: before round 1, rebuild the baseline two or three times with the prompt unchanged and score each build.